An elevator service company is building a triage form for its support desk. One question reads, "A secret for our Claude connection may have gotten out. Which procedure applies?" The developer needs the branching rule.

For an MCP tunnel in Claude Enterprise, the answer depends on what could be exposed:

- **One kind of token**, either connect or setup: follow the response for a token leak.
- **Both tokens**: follow the response for a compromise.
- **A private key**, of the certificate authority (CA) or the server certificate: compromise.
- **An Owner's account** (Owner or Primary Owner): compromise.

The split reflects what an attacker gains. A connect token alone can divert requests but not read them. Both tokens, a connect token with a private key, or an Owner's claude.ai session let an attacker run a proxy that Anthropic trusts and read requests, including OAuth tokens.